**When to remove a run from your client's active set**

Keep a workflow run (the execution of an agent-written, multi-agent program) in your active set through any pause, and drop it only once it has ended. In the Claude Managed Agents beta, a pause at the session's budget makes a run idle but leaves it unfinished. Add the run when the agent starts it, which `workflow_run.created` reports. Remove it on `workflow_run.status_ended`, since no `workflow_run.*` event for that run follows. The term for a run inside this window is "open."